# Zoom Probe SDK: Where the Docs and the Sample Disagree

The partner-built Zoom plugin for Claude, found in anthropics/knowledge-work-plugins on GitHub, includes validation notes in its Probe SDK skill. Those notes compare Zoom's Probe SDK documentation with the sample repository `zoom/probesdk-web`. They use the word "drift" for places where the documentation and the sample no longer match, and they list three contradictions and drift indicators.

| Indicator | In the docs | In the reference or sample |
|---|---|---|
| Doc snippet drift | Some docs use the video options key `type` | The reference and the sample prefer `rendererType` |
| Report shape drift | `basicInfo`/`supportedFeatures` | The sample README also references `basicInfoEntries`/`featureEntries` |
| Timeout example variance | Code snippets show a `connectTimeout` default | Code snippets show a different `connectTimeout` default |

The wording of each finding sets its limits. Only some docs use `type`, so the key mismatch is not described as universal. The sample README is said to "also" reference the `Entries` names, which means the notes report additional field names in the sample and do not claim that the documented ones are gone. For the timeout, the finding is that the snippets vary between docs and sample.

Two of these mismatches have a matching recommendation. Renderer options should be normalized through a shared utility in the app, and diagnostic report fields should be read through an adapter layer.